After an evening of working through filter menus on job sites, a systems administrator still has not found a combination that reflects what she is after. She could explain her ideal role to a friend in a sentence or two and would prefer to search that way.

The Dice integration for Claude, listed in the Claude Marketplace, works through conversation. A job seeker asks for what they want in natural language, refines the criteria through chat, and navigates to real opportunities drawn from Dice's database of active tech jobs. The listing presents this as a way to "skip the complexity of traditional job board filters."

In practice, she describes the position in her own words, adjusts her requirements in follow-up messages to narrow the search within Claude, and then goes to the openings that interest her.